A department chair has watched several AI products get labeled by faculty as ways to cheat. Before he lets a new one into his courses, he wants to know whether its makers thought about that reputation at all.

Pensive's makers say they did. The company, which builds on Claude, aims to create an AI Teaching Assistant (AI TA) that supports a team of human TAs and advances students' critical thinking skills. Co-founder Yoonseok Yang had seen instructors treat many student AI tools as cheating tools, and he described Pensive's goal as becoming an AI TA “endorsed by institutions and loved by educators rather than being viewed as a cheating tool.” According to Pensive's Claude case study, this approach led to partnerships with instructors at Columbia University, Harvey Mudd and UC Berkeley, where Yang himself studied.